# How to diagnose a refused Google Cloud token exchange in Claude Tag

Use these steps when a Google Cloud identity connected through Claude Tag's **Federated agent access** fails and Claude reports `injection failed` with HTTP 502. Either Google's token exchange turned down Claude's identity token, or the service account impersonation after it was refused. The error text won't tell you which check failed.

1. **Know the suspects.** The workload identity pool's provider or attribute condition may not accept the token. The federated identity may lack permission to act as the named service account. A VPC Service Controls perimeter may have refused the request.
2. **Read Cloud Audit Logs.** The Security Token Service API entry records the exchange. If you named a service account, the IAM Service Account Credentials API entry records the impersonation. Both belong to Data Access audit logs, which Google leaves off by default.
3. **Look for a perimeter refusal.** These appear in the Policy Denied audit log of whichever project holds the pool or the service account. Resolve one by adding an ingress rule.
4. **Treat an empty log with caution.** Google doesn't log every refused exchange, so the lack of an entry is no evidence that the token was never issued. Continue with the configuration checks in order: the attribute condition first, then the issuer, attribute mapping and audience, then the service account grant.
5. **Confirm the grant.** For a connection with a service account, the federated identity must hold a role on that account that allows `iam.serviceAccounts.getAccessToken`, for example `roles/iam.workloadIdentityUser`.

If every check passes, contact your Anthropic account team with the time of the failure and the audit log entry. Never send the token.